Dana maintains a web shop from a Windows desktop. With an update running in one terminal, she starts a Claude Code background session in another and gets an error containing `EUNKNOWN`. She can't tell whether to wait or to open a ticket with IT.

The answer depends on what else is running. On an npm installation of Claude Code, an `EUNKNOWN` that appears while this command is replacing the binary is temporary:

```bash
npm install -g @anthropic-ai/claude-code
```

Dana waits for the install to finish and starts the background session again with `/background` or `claude --bg`, which clears the error in that case.

The ticket is the right move in the other case. If `EUNKNOWN` shows up on Claude Code v2.1.212 or later while no npm install is running, she should ask her Windows administrator whether a restriction policy blocks the Claude Code executable.